Claude Security is an Anthropic product for security teams that works on a codebase in three steps. It scans the code the way a security researcher would. It then validates each finding before that finding reaches the team. Finally, it generates a targeted patch, which the team can open and work through in Claude Code. Anthropic's webinar page "Claude Security: Putting Claude to Work for Defenders" describes the product in these terms.